Temitope Njoroge has spent years of evenings fixing bugs in a small library she gives away for free, and a colleague mentioned that Anthropic has something for people like her. She wants to know what it is and what she would actually get.

The answer is the Claude for Open Source Program. Anthropic describes it as a way of saying thank you to open-source contributors, who, in its words, "keep the ecosystem running." The benefit is 6 months of free Claude Max 20x, which is a Claude subscription plan.

To get it, Temitope has to apply. Anthropic lists five kinds of contributors who should apply and also invites maintainers of projects the ecosystem quietly depends on, so her next step is to check where her work fits and submit an application.